`.claude/approvals.yml` is the policy file that turns on Claude Approvals, the GitHub pull request check that reports who still has to approve. The file goes at that path in the repository's root and has to be committed on the default branch. Cost is the thing to watch: as soon as the file is on the default branch, Claude Approvals can start billing.